When a platform enables Enterprise Frontier Safeguards (EFS) for a customer whose workspace is already linked to their user profile, the bucket attachment isn't split into pieces. Turning off Anthropic Human Review happens in the same Admin API call that attaches the customer-held bucket. That call also references the bucket twice, once for each storage field, so `transcripts_storage` and `safeguards_storage` end up pointing at one and the same bucket.